Priya, a computer science student, is building a capstone app in which classmates log in, post study notes, and upload files. Her course uses AWS Amplify Gen 2. She has written front ends before, but the server side is new to her, and she would like step-by-step guidance while working with Claude.

According to its listing on the Claude marketplace, the AWS Amplify plugin helps build full-stack apps, meaning apps with both a front end and a backend, with AWS Amplify Gen 2. It does so through guided workflows in five areas: authentication, data models, storage, GraphQL APIs, and Lambda functions.

Her plan lines up with that list: logins fall under authentication, notes under data models, and uploads under storage. The listing attaches these guided workflows to Gen 2, the generation her course uses. The plugin's page is claude.com/marketplace/plugins/aws-amplify, where "Add to Claude" adds it.